**Trimming caveats and long explanations from replies**

To get tighter replies from Claude Opus 5, tell it three things: stay focused, brief, and concise; keep disclaimers and caveats short; and answer requests for explanation with a high-level summary unless depth is specifically requested. A few sentences of this kind work well. Long system prompts call for a second touch, a short reminder toward the bottom, for example in a `<tone_preference>` tag:

```text
<tone_preference>
Keep outputs reasonably concise.
</tone_preference>
```